`request_counts` on a batch in Claude's Message Batches API counts the requests still processing and those with each result type. In a sample response returned immediately after a cancel call, with `processing_status` at `canceling`, both requests are still counted under `processing` and none appear under `canceled` yet:

```json
{
  "processing": 2,
  "succeeded": 0,
  "errored": 0,
  "canceled": 0,
  "expired": 0
}
```